Rebecca administers a fleet of laptops for a game studio whose engineers let Claude edit and run code without approving each action. She needs a short to-do list so that this keeps working past February 2027.

The studio uses Claude Desktop on 3P with the Claude API, meaning `inferenceProvider` is set to `anthropic`, and the engineers rely on Auto mode. Claude Code's built-in safety check, which reviews Auto mode actions when the provider doesn't, ends on February 16, 2027, at 10 AM Pacific Time (18:00 UTC). Rebecca has two tasks before then:

1. Confirm that the provider reviews actions, separately for each model that her users can select.
2. Update Claude Desktop to 19.9903.1 or later on every device.

The first task matters because an unreviewed action waits for approval or doesn't run after that date. The second matters because turns in Auto mode can fail on earlier versions.